**Q: We never got our quality clauses captured when we set up Claude for Manufacturing. If I ask for a supplier quote request now, is Claude supposed to fill in the usual industry clauses?**

No, the supplier-quote-request skill tells Claude not to do that. When the clause set captured by the plugin's `onboarding` skill is unavailable, the instruction is to list the clauses found on the current part record and flag the whole set as unverified. Claude is specifically told not to assemble a plausible standard list from what plants usually require. The skill's reason is that a confidently wrong clause list is worse than an admitted gap, because the buyer will not re-check a list that looks complete and certain.